**`CLAUDE_CODE_MCP_AUTO_BACKGROUND_MS`**

`CLAUDE_CODE_MCP_AUTO_BACKGROUND_MS` controls the automatic backgrounding of slow MCP tool calls in Claude Code. Version 2.1.212 introduced the behavior: an MCP tool call that runs longer than 2 minutes moves to the background automatically so the session stays usable. The variable has two uses. It can configure a different threshold, and it can disable the automatic move.